**Worked example: from MCP newcomer to maintainer nominee**

Suppose that Priya builds MCP clients and wants to invest in the Model Context Protocol (MCP) ecosystem. SEP-1302 (created 2025-08-05, Final, kept as a historical record that omits later changes) lays out a four-step on-ramp, and her path follows it.

First, she joins the Discord and follows the Interest Groups relevant to her. Interest Groups are the discussion spaces that collect problems MCP might solve. She attends live calls and participates.

Second, she offers to facilitate calls, and she contributes her use cases to SEP proposals and other work. If she wants to be a group's Facilitator, she can nominate herself, because the role is informal and open to anyone in either a Working Group or an Interest Group. Her task would be to help shepherd discussion and collaboration within that group. She should not expect it to make her a maintainer, since facilitating does not result in a maintainership role across the MCP organization.

Third, once she is comfortable contributing to deliverables, she jumps in on Working Group work. A Working Group is organized around collaboration on a specific SEP, a themed series of SEPs, or an officially endorsed Project, so she picks one whose target matches her experience.

Fourth, she keeps contributing for a period of time. In the on-ramp, this sustained work is what gets a contributor noticed by Working Group maintainers and nominated as a new maintainer.